**Q: Reading Claude API output in TypeScript: fine to grab the first content item and print it?**

Loop instead, and check the type every time. The `content` of a `messages.create` response is an array of blocks. A simple text reply usually has a single `text` block, but Claude can send back several, including tool calls and thinking, so code shouldn't assume what any given block is.

With the Anthropic TypeScript SDK, where `response` is the result of `client.messages.create`, the pattern is:

```typescript
for (const block of response.content) {
  if (block.type === "text") {
    console.log(block.text);
  }
}
```

This prints every text block and passes over blocks of any other type.